A few lines of Terraform are enough to declare a vault that stores credentials for agents:

```terraform
resource "anthropic_beta_vault" "example_beta_vault" {
  display_name = "Example vault"
  metadata     = { environment = "production" }
}
```

Here the vault's readable name is a quoted string, and its metadata is a map in braces. Both values, like the label `example_beta_vault`, are only documentation samples. The resource type that the block uses is `anthropic_beta_vault`, from the public beta Anthropic Terraform provider.